The Claude Code installer does not update PATH, the list of directories a shell searches for programs, in these four situations, among others. WSL: you ran the installer inside WSL. CI: the `CI` environment variable is `true` or `1`. No terminal: the installer's output was redirected, as with `> install.log` or in a container build. Another install: a different `claude` is still in PATH after the installer runs, which calls for a check for conflicting installations. If a new terminal can't find `claude`, add the install directory yourself.